Cowork Session Fixer is a plugin listed in the Claude marketplace. It addresses one specific bug in Claude Cowork, the one that produces the message "RPC error: process with name already running". According to its listing, the plugin fixes this error by detecting orphaned session processes, meaning processes left over from a session, and then clearing them.